**`HTTPS_PROXY` and `HTTP_PROXY` with proxy authorization**

`HTTPS_PROXY` and `HTTP_PROXY` are the variables the Claude Code self-hosted runner checks for a proxy URL when `--proxy-authorization-command` or `--proxy-authorization-file` (v2.1.238 or later) is set. At least one must hold an `http://` or `https://` URL, or the runner refuses to start. Upper-case and lower-case spellings of both names are read. `ALL_PROXY` is not consulted. Self-hosted environments are in public beta on Team and Enterprise plans.